Late on a Friday, an on-call engineer at a consulting firm sees the embedded Zoom meeting on the client dashboard reject users with a 401, and the console mentions a signature. He has no idea which team to page.

The fast decision tree in the Zoom plugin's Meeting SDK Web Client View runbook (in Anthropic's knowledge-work-plugins repository) maps this symptom directly:

```
401/signature errors -> backend signature claims/time skew/app credentials mismatch.
```

That gives three suspects. The claims in the signature may be wrong; the runbook lists the Meeting SDK signature, or JWT, as backend-generated, so the backend is where to look. There may be time skew. Or the app credentials, the Meeting SDK Client ID and Secret, may not match. The engineer checks those three before digging into front-end code.